A student in an online sailing school's chat gets one answer stopped, then asks something harmless about knots and is turned away again. The app appends each new message to the full history and sends it all to the same Claude model, as it does after any reply.

The first stop was a streaming refusal: a safety classifier ended the Messages API stream with `stop_reason` `"refusal"`. A declined turn affects the rest of the conversation. For as long as it remains in the history, later requests to the same model keep being refused.

The app therefore needs a cleanup step before the conversation continues. When the stream ends, check the stop reason. On `"refusal"`, take the declined turn out of the messages list, skip saving the partial reply, and show the student a notice instead. The question about knots then goes out without the declined turn attached.